An `await foreach` loop needs an `IAsyncEnumerable` to iterate over. When a streaming message request goes through `WithRawResponse` in the Anthropic C# SDK, what comes back first is a raw response, on which HTTP details such as headers can be read. One more call deserializes that Claude API stream into the enumerable the loop expects:

```csharp
using System;

var response = await client.WithRawResponse.Messages.CreateStreaming(parameters);
var headers = response.Headers;

await foreach (var item in response.Enumerate())
{
    Console.WriteLine(item);
}
```

That call is `Enumerate()`.